A GKE install of Claude Managed Agents sandboxes that says nothing about DNS or the Agent Sandbox API version gets two defaults from the `cma-sandboxes` chart: DNS is assumed to be `kubeDns`, and the API version is `auto`. To fix the version at `v1alpha1` or `v1beta1`, set `gke.sandboxAPIVersion`. To describe a cluster that serves DNS another way, such as `cloudDns` or `nodeLocalCache`, set `gke.dns`; `nodeLocalCache` also requires `gke.kubeDnsUpstreamIP`.